**Go/no-go meeting minutes: retiring the staging MCP tunnel (Claude Enterprise)**

*Item 1: why act at all.* Tomas asked whether the unused tunnel could be ignored. Lena answered that nothing stops on its own: the tunnel stack on the cluster keeps running, and the tokens and certificate authority (CA) stay there, until the tunnel is removed. She added that removal is permanent.

*Item 2: which procedure.* The group checked three conditions.

- Will another cluster or host keep serving the tunnel? No. Had the answer been yes, only the one cluster or host would be removed.
- Is a compromise suspected? No. A yes would have meant following the response procedure for a compromised MCP tunnel in place of ordinary removal.
- Is it a research preview tunnel? Its claude.ai page has a **Connect tokens** section and shows neither a **Beta** badge nor a **Beta token**, so no. Otherwise "Upgrading from research preview" would be read before anything else.

*Item 3: sequence.* Connectors are removed, the stack is stopped, the tunnel is archived, and credentials are deleted. Nobody starts a step until the previous one is finished.

*Item 4: archiving.* Tomas proposed clicking **Archive** and skipping the tokens. This was rejected, since archiving leaves tokens unrevoked. Amara, the Primary Owner (an Owner could also do it), will open the tunnel from **Organization settings > Tunnels** at https://claude.ai/admin-settings/tunnels. She will choose **Revoke** in the three-dot menu of every entry under **Connect tokens** and **Setup tokens**, then **Archive** from the three-dot menu at the top. The group noted that archiving is permanent and disconnects the tunnel's clusters and hosts.

*Decision:* go.